A spend reading of `"0"` in a Claude API spend summary does not always mean the member spent nothing, since that value also appears while the reading is temporarily unavailable. Other readings can be fractional, such as `"12050.5"` cents in USD, with as many as three decimal places, as metered usage keeps fractions of a cent. This non-negative decimal string in the currency's minor unit, covering the current period so far, is `period_to_date_spend` on `BetaSpendSummary` in the beta organization API.